# Questions and Answers: Producing a PDF Report with applying-brand-guidelines

*These answers describe applying-brand-guidelines, an example custom skill in Anthropic's claude-cookbooks repository that gives Claude branding instructions for the fictional Acme Corporation.*

**Does the skill have rules specific to PDFs?**
Yes. PDF is one of three formats with separate document standards. PowerPoint presentations get slide templates and layout rules, Excel spreadsheets get cell formatting and chart defaults, and PDF documents get page layout and section formatting.

**What goes at the top and bottom of the page?**
Reading left to right, the header shows the company logo, the document title and the page number. The footer, in the same order, shows the copyright notice, the date and the classification.

**How is the text spaced?**
All four margins measure 1 inch. Lines are set at 1.15 spacing, with 12pt after each paragraph.

**How should the date and figures be written?**
Dates take the form Month DD, YYYY. Thousands are separated by commas, currency follows $X,XXX.XX, and percentages keep a single decimal place (XX.X%). Within a table, text aligns left and numbers align right.

**What should the report sound like?**
The tone of voice has four parts. It is professional (formal yet approachable), clear (simple language with jargon avoided), active (active voice and action-oriented) and positive (attention on solutions and benefits).

**Is any wording provided?**
The skill offers standard openings such as "Our commitment to innovation..." and "Delivering excellence through...", and standard closings such as "We look forward to serving your needs." and "Together, we achieve excellence."